The performance-report skill in Anthropic's Marketing plugin (GitHub repository anthropics/knowledge-work-plugins) warns against optimizing one marketing channel in isolation based on single-touch attribution, meaning a model that gives all credit for a conversion to one interaction. It names two predictable distortions. Awareness channels (display, social, PR) will always look bad in last-touch models, which credit only the final interaction before conversion. Conversion channels (search, retargeting) will always look bad in first-touch models, which credit only the first interaction.